**Q: Which integrations first for claude-tag-oncall?**

The README for claude-tag-oncall, the plugin that gives @Claude oncall skills in Slack, lists the kinds of connected tools it works best with roughly in priority order:

1. Code host
2. Metrics / monitoring
3. Error tracking
4. Paging / incidents
5. Tickets
6. Runbooks / docs
7. Feature flags
8. Status page

The ordering is described as rough, and none of these are required to start; Claude does not need all of them connected. The README singles out monitoring as "extremely important, not a nice-to-have", since an investigation has no live metric access without a monitoring connector.